**Replacing Claude Code's system prompt and adding to it in one command**

Dropping Claude Code's default system prompt doesn't stop you from appending more instructions. Choose one replacement flag, `--system-prompt` or `--system-prompt-file`, and add an append flag, `--append-system-prompt` or `--append-system-prompt-file`, to the same command.

```bash
claude --system-prompt "You are a Python expert" --append-system-prompt-file ./style-rules.txt
```

If your instructions are split between a file and an inline string of the same kind, Claude Code v2.1.283 or later takes a flag and its own file form together and applies both.